**These Compliance API headers don't add up. 14:38:02 plus 25 seconds is 14:38:27, but the reset says 14:38:25. Is this a bug?**

```http
HTTP/1.1 429 Too Many Requests
date: Tue, 21 Apr 2026 14:38:02 GMT
retry-after: 25
anthropic-ratelimit-requests-reset: 2026-04-21T14:38:25Z
```

It's expected. On a Compliance API 429, `retry-after` might include a small safety margin beyond `anthropic-ratelimit-requests-reset`, the timestamp at which the rate-limit window resets. When the two disagree, honor `retry-after`: here, wait the full 25 seconds before the next request.

Handle the case where `retry-after` never reaches you as well, for example because an intermediary stripped it. The fallback is exponential backoff: start with a 1-second wait and double it on each further attempt, up to 60 seconds.